**Q: Our pilot agent worked. How do we expand across the firm without building a separate one for every department?**

Anthropic's October 30, 2025 article "Building AI agents for financial services" says the key to scaling is moving from point solutions, the one-off fixes for individual problems, to shared infrastructure that serves multiple departments.

Its example is a document processing capability used across the organization. The same AI system that automates bank reconciliations and invoice processing can help compliance teams analyze regulatory documents and support various departments with financial data extraction. Each department contributes use cases that strengthen the core capability, and each benefits from improvements that other teams drive.